**When every answer needs a rewrite**

Marisol runs a small bakery and asks Claude for help with her weekly newsletter. Her request is usually one line, "write this week's newsletter," and she spends twenty minutes reshaping whatever comes back.

The fix lies in the prompt. Being specific is one of the most effective ways to improve results from Claude, as Claude Academy's Claude with Amazon Bedrock course teaches. A one-line request leaves length, structure and content up to the model's interpretation. Marisol can instead give clear guidelines or steps that direct Claude toward the output she wants:

```
Write this week's bakery newsletter.

Guidelines:
1. Keep under 250 words
2. Open with the seasonal loaf
3. End with weekend opening hours
```

Each numbered line states a decision that Marisol had been making afterward by editing.